**How do I get an Analytics API key in Claude Enterprise?**

*I help run our Claude Enterprise org and assumed I could just generate a key for the Claude Enterprise Analytics API myself. What's the process?*

You can do it yourself only if you're the organization's primary owner. No other role can turn on the Analytics API or create Analytics API keys. The primary owner follows these steps:

1. Open the API settings page in claude.ai (**API** under **Organization settings**, at claude.ai/admin-settings/api-access).
2. Switch on the **Analytics API** toggle.
3. In the **Keys** section, click **Create key**.
4. Give the key a name and select the `read:analytics` scope.
5. Click **Create**.
6. Copy the secret that appears and put it in your secrets manager.